**Q: When Claude Code forks an agent, does the fork receive all the subdirectory AGENTS.md files a second time?**

It depends on how the fork started. In its two modes that load `AGENTS.md`, the built-in agents-md mod hooks `agent.spawn` on `fork: true` and handles three cases:

- A fork that the Agent tool starts shares its parent's prompt prefix. The mod copies the nested files already delivered to the parent loop over to the fork's loop, and does not attach them again.
- A run that resumes a fork is passed on untouched, and the fork keeps the set its own loop was given.
- A fork that no tool call starts (`/fork`, `/subtask`, or `/btw`'s fork key, all with an empty `tool_use_id`) begins from an empty set, since it may hold an older transcript than its parent's.